`CLAUDE_PLUGIN_ROOT` and `CLAUDE_PLUGIN_DATA` are environment variables that every Claude Code plugin hook process receives. The process also gets one `CLAUDE_PLUGIN_OPTION_<KEY>` variable for each user configuration value, meaning the `userConfig` values that Claude Code prompts the user for. A hook's script can read all of these from its environment:

```bash
echo "$CLAUDE_PLUGIN_ROOT"
echo "$CLAUDE_PLUGIN_DATA"
```